In Anthropic's claude-for-legal repository, the vendor-agreement-review skill opens its liability cap procedure with the treatment of damages. Claude is told to establish whether the cap applies to all liability or only to direct damages, and to state both treatments, direct and indirect/consequential, explicitly in the finding. The skill's reason is that a 12-month cap on direct damages with uncapped consequential damages is "a completely different position" from a 12-month aggregate cap.